Adversarial verification and the completeness critic are two checking patterns offered to `claude-opus-5-6` by `Workflow`, the custom fan-out tool in Anthropic's orchestration mode example (Python SDK, Claude API). The tool's description defines them this way:

```text
adversarial verification (a second wave of agents checks the first wave's findings against the source), a completeness critic (one agent hunts for what the others missed)
```

The first uses a wave of agents and targets findings already made. The second uses one agent and targets gaps.